**Telemetry headers** is the Claude for Government setting where an administrator enters headers that every product sends with each telemetry request, such as an Authorization header carrying the token of the agency's OpenTelemetry collector. None are set by default. It is the place for a collector credential, because Claude for Government does not deliver the `otlpHeadersHelper` or `otlpAuthMode` keys. Each member's app receives the headers and sends its telemetry directly, so the credential should be one that can only send data to the collector.